Allowing one extra address range in an MCP tunnel proxy can cut off upstream MCP servers that worked before. Suppose a server lives in `10.0.0.0/8` and you configure a list containing only a new CIDR: the built-in RFC1918 allowance is gone, and that server's range is no longer permitted. The cause is the replace behavior of `upstream.allowed_ips` in MCP tunnels on Claude Platform, a research preview feature. Write every private range still in use into the list next to the new entry.